**Q: I've got several connectors set up in Claude, but I only want one of them active in the chat I'm in. Do I have to remove the others?**

No, removal isn't necessary. Claude lets you enable or disable configured connectors, including custom connectors to remote MCP servers, for each conversation. Click the "+" button on the lower left of the chat interface, then choose "Connectors." Your configured connectors appear there with toggles. Turn on the one you want for this conversation and turn off the rest. Removing a custom connector is a separate action, done from the connector's three-dot menu in your connectors list, and you would have to add the connector again to use it afterward.